Hana, a biology graduate student, downloaded an analysis pipeline written by a lab she has never met. She starts Claude Code in it, a dialog asks whether she trusts the folder, and she is about to accept it like a cookie banner.

That workspace trust dialog has real consequences. Once she trusts a folder in Claude Code, its files can run commands on her computer. Hooks are one route, and the `apiKeyHelper` setting, a helper command, is another.

Because Hana didn't write this repository, she should read its configuration before accepting. That means each `.claude/` folder and each `.mcp.json` file in it. Checking the top level isn't enough: the ones in subdirectories need reading too, so she searches the whole tree for both names, opens what she finds, and only then decides whether to trust the repository.